**Q: As a statistician, I expect a simulation report to have a full subsection on Monte Carlo error and seed checks. Clinical Trial Forecast reports always include one, don't they?**

No, they normally do not. The style guide of Anthropic's Clinical Trial Forecast skill, in the `anthropics/life-sciences` repository, keeps these topics short. Four items each get one sentence or a line in a table: powering at the expected effect (when conditional power is about 0.99), Monte Carlo error, the two-seed check and implementation housekeeping. The guide says they are never a subsection of their own unless they actually move the estimate. That exception is the only route to longer treatment, since the report's space is meant to follow what is load-bearing for the forecast's uncertainty.